The Griffin31 plugin for Claude includes three components. One is a connector, also called Griffin31, which connects to api.griffin31.ai. The other two are skills, named get-started and remediate. The get-started skill opens the Griffin31 account when an engineer begins, and the remediate skill applies Griffin31 recommendations in the customer's Microsoft admin portals.